Priya runs procurement at a logistics company, and an engineering director has asked her to look at one tool that would serve the people who write code, the people who check it for security holes, and the people who maintain the shared infrastructure. She wants to know whether any such product built on Claude is sold through Anthropic's channel.

GitLab is one candidate. It appears on the Claude Marketplace under the label "Powered by Claude." Its listing calls it a unified DevSecOps platform, meaning a single system that joins development, security and operations work. The listing names three groups of users: developers, security teams and platform teams. It says they use GitLab to plan, build, secure and ship software. Those three groups match the ones in Priya's request, so she can send the director GitLab's listing as a starting point.